A travel-booking company plans to build its next itinerary assistant around an experimental Claude capability. The tech lead must tell the product manager what risks come with that choice before the launch is scheduled.

On the Claude API, such capabilities are beta features, enabled with the `anthropic-beta` header or the SDK's `betas` parameter. They are experimental, and four things may apply:

- They may have breaking changes, which come with notice.
- They may be deprecated or removed.
- Their rate limits or pricing may be different.
- Some regions may not have them.

For this team, that means checking availability in each region where the assistant will run and confirming the beta's price and limits before estimating costs. Updates to beta features appear in the Claude Platform release notes, so the lead follows them.